Zoltan Barzani wrote the support chatbot for a small bicycle shop, and it calls the Claude API directly. Some customers troubleshoot a repair over many turns, and he would like to send only what is new on each one. His question is what to add to his calls.

Two additions enable message threads in a developer's own requests. One is the `thread` parameter. The other is this beta header:

```
message-threads-2026-08-12
```

The date inside the header differs from the date of Anthropic's public beta announcement, November 2, 2026, so Zoltan should copy the string exactly. With both in place, his first request includes the full conversation and starts a thread. Each request that follows sends just the new messages and the ID of the previous response. He needs to plan for pauses too, since a thread expires 5 minutes after its last request.